A landscaping-software company writes garden proposals with Claude for the nurseries that subscribe to it, and all of those calls leave from its Google Cloud project. Its infrastructure lead would like any prompts and responses that get retained to end up in storage the company itself owns.

Enterprise Frontier Safeguards (EFS) on Claude models on Google Cloud (Google managed) does this. The company counts as a platform, meaning a business that serves Claude to its own customers, and each nursery is an end customer. With EFS on, retained prompts and responses are stored in a Cloud Storage bucket in the platform's own Google Cloud project.

EFS is in beta, and Google Cloud's name for that stage is Preview. The company starts by linking its projects in Anthropic's Verification Portal, then asks its Anthropic account team to approve it as an EFS platform.